**Am I right that an entry in the Claude Cookbooks `registry.yaml` needs six fields?**

Yes. The `add-registry` command in anthropics/claude-cookbooks lists six required fields: `title`, `description`, `path`, `authors`, `date` and `categories`. The `path` is the notebook's path relative to the repository root, and `authors` is a list of GitHub usernames. The command's example entry shows all six together:

```yaml
- title: Example Notebook Title
  description: Brief description of what this notebook covers and teaches users.
  path: category/notebook_name.ipynb
  authors:
  - github-username
  date: 'YYYY-MM-DD'
  categories:
  - Category Name
```

Both `authors` and `categories` are written as YAML lists, even when they hold a single item as they do in this example.